Overwhelmed by a mixed list of chores, a school office administrator named Hollis wonders which of them fit as one-click buttons in Anthropic's email-agent demo, found in the claude-agent-sdk-demos repository. The list covers reminders, cleanup, reading long messages and passing reports along.

The demo's action-creator skill describes four common patterns for actions, its name for user-triggered chat buttons:

1. Sending an email to a specific recipient: compose from a template, send, return the result.
2. A bulk email operation: search, filter, apply an operation to each email, return a count.
3. AI-powered email processing: get an email, have AI analyze it, use the result to take action, return a summary.
4. Email forwarding with enhancement: get an email, run AI analysis, compose and send an enhanced forward, label the original.

Hollis's reminders match the first pattern, cleanup the second, long messages the third, and passed-along reports the fourth.